**Will the dependency list need new names?**

A build engineer, Tomás, looks after pipelines that pull in several Model Context Protocol (MCP) extension repositories. After reading that extensions now carry maturity stages, he starts a script to search for package names and import paths that might break.

The script is unnecessary. SEP-3392, "Extension Lifecycle" (created 2026-09-25, Final), renames no extension repository. Repository URLs, package names and module paths therefore stay as they are. An extension's stage (Experimental, Beta or Stable) is shown by the directory that holds its specification, not by a renamed repository.

Existing Experimental repositories, such as `experimental-ext-interceptors` and `experimental-ext-variants`, are left unchanged. Tomás has one separate thing to check: some specifications move between directories inside their repositories, so links to old specification paths on a default branch can break even though the repository address is the same.